**Beginner here, cleaning up after some test uploads to Claude's Files API. Before removing a file I'd like to confirm what it is. Which Python calls do that?**

Use `client.files.retrieve_metadata(file_id)` to retrieve information about a specific file, and `client.files.delete(file_id)` to delete it from your workspace. Both take the `id` that the upload returned:

```python
import anthropic

client = anthropic.Anthropic()
file_id = "file_011CNha8iCJcU1wXNR6q4V8w"

file = client.files.retrieve_metadata(file_id)
print(file)

client.files.delete(file_id)
```

Check the printed metadata before running the last line, because deleted files cannot be recovered. A file becomes inaccessible through the API shortly after deletion, though it may persist in active Messages API calls and associated tool uses.